**A model-by-model checklist with one answer**

A construction bid estimator sends hard takeoff calculations to Claude Fable 5.2 and short email summaries to other Claude models, all from one workspace. After that workspace moved to writing sealed records into the company's bucket, the developer started a checklist to mark which models are included.

Every row gets the same mark. Enterprise Frontier Safeguards (EFS), in beta, is Zero Data Retention for eligible organizations, and on Claude Platform its scope is the workspace. Once it takes effect, it applies to every request to every model there, including models that don't require data retention.

The useful checklist is by feature. EFS covers Messages API requests, but not data that features store for their own use, such as code execution containers, Files API uploads, Batch API results and Claude Managed Agents sessions.